# How to let Claude Tag sessions send POST requests to a host

Suppose sessions that use a Claude Tag Bundle must read from and submit data to `api.example.com` on port 8443. You do this by creating a Bundle Domain, a network rule on the Bundle, with the Claude API's beta Create Bundle Domain endpoint.

1. Find the Bundle's identifier. It starts with `capp_` and goes in the URL as `bundle_id`.
2. Set `action` to `{"type": "allow"}` so that the requests pass. The other choice, `{"type": "block"}`, refuses them.
3. Describe the requests in `match`, starting with `hosts`. The fields `methods`, `path_patterns` and `ports` are optional.
4. List the methods. An allow defaults to `GET`, `HEAD` and `OPTIONS`, so `POST` must be added. Allowing a named host also stops other methods that only the environment allowed, so include every method the sessions need.
5. List the ports. An allow defaults to `[443]` and cannot have null ports.

```bash
curl https://api.anthropic.com/v1/organizations/claude_tag/bundles/$BUNDLE_ID/domains \
    -H 'Content-Type: application/json' \
    -H 'anthropic-version: 2026-10-21' \
    -H 'anthropic-beta: experimental-claude-tag-2026-10-21' \
    -H "Authorization: Bearer $ANTHROPIC_API_KEY" \
    -d '{
          "action": {"type": "allow"},
          "match": {
            "hosts": ["api.example.com"],
            "methods": ["GET", "HEAD", "OPTIONS", "POST"],
            "ports": [8443]
          }
        }'
```

The accepted methods are `GET`, `HEAD`, `POST`, `PUT`, `PATCH`, `DELETE` and `OPTIONS`. Sending `"methods": null` covers all of them, `POST` and `DELETE` included, which is wider than this task needs. A block has different defaults: every method, and null ports, meaning every port.

The response gives the new rule's own `id`, which starts with `apr_`.